"Resume where I left off" was a popular request for an aerospace supplier's in-house reader of Cowork conversations. The developer saved the page token as a bookmark. It worked after lunch, but two days later the bookmark produced an error.

The token is a pagination cursor from the Compliance API (Claude Enterprise organizations only), returned as `next_page` by `GET /v1/compliance/apps/sessions/local/{session_id}/messages`. A walk, meaning one pass through a transcript page by page, has cursors that expire 24 hours after its first page. The clock starts at that first page, not at the latest one. An expired cursor gets 400 Bad Request, with a message telling the caller to restart without the `page` parameter.

The reader should therefore begin a fresh walk with no `page`. That restarted walk reflects the current retention boundary, so calls that have aged past the retention period in the meantime are no longer returned.